Memory isolation, as Anthropic's "Zero Trust for AI Agents" guide defines it, is the enforcement of strict boundaries between sessions and between users of an AI agent. The guide names two risks that arise when the boundaries are missing. Poisoned context from one conversation can influence future interactions, and a compromised session can reach data from earlier sessions. Session isolation keeps information from one conversation from affecting another, which limits how long a successful poisoning attempt persists.